The IDC Business Value Solution Brief for Claude Code, an Anthropic-sponsored study of four U.S. organizations, was written for technology, engineering, and finance leaders. It addresses two questions that those leaders are deciding: where agentic coding, meaning the use of coding agents like Claude Code, fits in their organization, and what to measure as they adopt it.